**Can a deployment attach a memory store from a different workspace, as long as it's in my organization?**

It cannot. According to the schema for the `anthropic_beta_deployments` data source in the Anthropic Terraform provider, the store named by `memory_store_id` must belong to the caller's organization and workspace, so sharing an organization is not enough. The attribute lives at `items.resources.memory_store.memory_store_id` and holds the memory store ID, a string in the form `memstore_...`. It is one of three read-only attributes on a memory store resource, next to `access` (the access mode) and `instructions` (guidance for the agent).